Missing runs in a Compliance API export of cloud sessions can trace back to how a user filled in the scheduled task form. Say the user wanted the task to start on a GitHub event and added that trigger. Attaching a repository or an API trigger has the same effect. What the user built is a Claude Code cloud scheduled task, and the remote session list (available to Claude Enterprise organizations) omits most of its runs, though it can include one that belongs to a project in the new projects experience.